Carrying traffic and authenticating are separate jobs, and an MCP tunnel on Claude Platform (research preview) does only the first. A Claude Managed Agents session therefore gets any OAuth or bearer-token credential for the upstream MCP server from a vault. While creating the session in the Claude Console, look at the server's card. **Connect** means you can save the credential from there, whereas **Needs vault** means you add, under **Credential vaults**, a vault with a credential for the URL shown at **Resolves to**. Servers that require no authentication need neither step.